# Troubleshooting: streaming from the Go tool runner

These entries cover the Go SDK's tool runner (beta), which runs your tools when Claude calls them and repeats API calls until the loop ends.

**I built the runner with `NewToolRunner` and want events.** Go streams through a different constructor. Create the runner with `client.Beta.Messages.NewToolRunnerStreaming`, passing a `[]anthropic.BetaTool` and an `anthropic.BetaToolRunnerParams`, then range over `runner.AllStreaming(ctx)`.

**My loop variable is not an event.** `AllStreaming` yields one event stream per API call. Range over that stream as well.

**Errors go unnoticed.** Both ranges return an `err`, and each must be checked.

**I see text but not tool input.** Switch on the delta type and handle `BetaInputJSONDelta` beside `BetaTextDelta`.

```go
runner := client.Beta.Messages.NewToolRunnerStreaming(
	[]anthropic.BetaTool{calculateSum},
	anthropic.BetaToolRunnerParams{
		BetaMessageNewParams: anthropic.BetaMessageNewParams{
			Model:     anthropic.ModelClaudeOpus5_6,
			MaxTokens: 1024,
			Messages: []anthropic.BetaMessageParam{
				anthropic.NewBetaUserMessage(anthropic.NewBetaTextBlock("What is 15 + 27?")),
			},
		},
	},
)

for events, err := range runner.AllStreaming(ctx) {
	if err != nil {
		log.Fatal(err)
	}
	for event, err := range events {
		if err != nil {
			log.Fatal(err)
		}
		switch eventVariant := event.AsAny().(type) {
		case anthropic.BetaRawContentBlockDeltaEvent:
			switch deltaVariant := eventVariant.Delta.AsAny().(type) {
			case anthropic.BetaTextDelta:
				fmt.Print(deltaVariant.Text)
			case anthropic.BetaInputJSONDelta:
				fmt.Print(deltaVariant.PartialJSON)
			}
		case anthropic.BetaRawMessageStopEvent:
			fmt.Println()
		}
	}
}
```

Here `client` comes from `anthropic.NewClient()`, `ctx` from `context.Background()`, and `calculateSum` is a tool defined earlier. The first type switch, on `event.AsAny()`, identifies the event. The second, on `Delta.AsAny()`, separates `.Text` from `.PartialJSON`. A `BetaRawMessageStopEvent` prints a newline, so each message's output ends on its own line.